**I assume every user event in the Windows Zoom Video SDK delegate hands me an `IZoomVideoSDKUserHelper*`. True?**

Not all of them. In the Zoom plugin's reference for `IZoomVideoSDKDelegate` on Windows, three of the five user callbacks receive the helper. `onUserJoin` and `onUserLeave` get the helper plus a list of users, and `onUserHostChanged` gets the helper plus one user. The other two, `onUserManagerChanged` (manager status changes) and `onUserNameChanged` (a name changes), receive only the `IZoomVideoSDKUser*`.

```cpp
void onUserJoin(IZoomVideoSDKUserHelper* helper,
                IVideoSDKVector<IZoomVideoSDKUser*>* userList) override {}
void onUserLeave(IZoomVideoSDKUserHelper* helper,
                 IVideoSDKVector<IZoomVideoSDKUser*>* userList) override {}
void onUserHostChanged(IZoomVideoSDKUserHelper* helper,
                       IZoomVideoSDKUser* user) override {}
void onUserManagerChanged(IZoomVideoSDKUser* user) override {}
void onUserNameChanged(IZoomVideoSDKUser* user) override {}
```